In the customer-escalation skill of Anthropic's customer-support plugin (anthropics/knowledge-work-plugins repository), the L2 → Product path goes from senior support, known as L2, to product management. It applies in four situations: a feature gap is causing customer pain, a design decision is needed, a workflow doesn't match customer expectations, or competing customer needs require prioritization. The escalation should give the customer use case, the business impact, the frequency of the request and, if known, the competitive pressure.